The decision meeting is over: the risk lead approved how long Claude content is kept and wants conversation records flowing to the security team. Mei, an administrator at the retailer, now needs to know where to make it happen and who has to be at the keyboard.

In Claude Enterprise, both controls live in Organization settings. One is retention, the organization-wide window for keeping conversation content. The other is the Compliance API, the record that carries activity feed events, chat data and file content; it is generally available on Enterprise plans, excluding Public Sector organizations. The Primary Owner is the person who turns the Compliance API on, so Mei schedules time with them.

Two help articles cover the steps: "Configure custom data retention controls for Enterprise plans" for the window, and "Access the Compliance API" for enabling the record and routing it into an existing review.